Tomás leads engineering at a logistics firm. His developers want to use an outside coding agent that calls Claude, and the company already pays Anthropic directly. He would like the agent's usage to land on that same bill, with a cap he controls, and he does not want to hand the vendor a secret credential.

Linked billing on the Claude Platform, introduced in beta on November 17, 2026, is built for this arrangement. It lets third-party platforms, such as coding agents and workflow automation tools, have their end customers pay for Claude API usage without sharing an API key. As the end customer, Tomás's company keeps its existing Anthropic billing and sets its own spend limits. The condition is that the coding agent must support linked billing; if it does, he links the organization from that platform.